The `Anthropic::GoogleCloudClient` class, in beta in the Anthropic Ruby SDK, can receive its workspace ID in two ways. Code can pass `workspace_id:` when the client is constructed, or the process can have the `ANTHROPIC_GOOGLE_CLOUD_WORKSPACE_ID` environment variable set. The client serves Claude Models on Google Cloud (Anthropic managed). It ships inside the main `anthropic` gem and needs `googleauth` installed next to it.

```ruby
# workspace_id holds your workspace ID
client = Anthropic::GoogleCloudClient.new(workspace_id: workspace_id)
```